**Q: Tempted to switch on `runToolsEagerly`. Does my check on the stop reason still happen before anything executes?**

Not necessarily. With the Claude SDK option `run_tools_eagerly` / `runToolsEagerly`, a tool call that is complete can run before the response stops, which means it may execute before `stop_reason` is known.

That matters because the general rule is to run tools only when `stop_reason` is `tool_use`, and on a stream only after `message_stop`. On Claude Opus 5.6 and Claude Sonnet 5.6, a response can end with `schema_enforcement_failed` when output never matches the schema, and tool calls in such a response must not run. With eager running, a finished call may already have executed by then. If a tool must never run ahead of that check, leave the option off.